A single Zoom Classic OAuth scope can correspond to several Granular scopes. The partner-built Zoom plugin's scopes architecture guide shows this with meetings. The Classic `meeting:read` is equivalent to `meeting:read:meeting:user` plus `meeting:read:list_meetings:user`. The Classic `meeting:write:admin` is equivalent to `meeting:write:meeting:admin` plus `meeting:write:settings:admin` and more, so those two do not make up the complete equivalent on their own.